**Q: Is there a worked idea for handling meeting invites in the Claude Agent SDK email agent demo's UI design? I'm new and want to see how the parts fit.**

Yes, the demo's undated UI state proposal sketches a Meeting Calendar use case. The stored data is the `meeting_calendar` state, defined in `meeting-calendar.ts` with the initial value `{ events: [] }`. Around it sit three kinds of files:

- **Components**, which display the state: `calendar-week-view.tsx` (week calendar), `upcoming-events-list.tsx` (upcoming events) and `event-timeline.tsx` (timeline view).
- **Actions**: `accept-meeting.ts` accepts an invite, `decline-meeting.ts` declines one, and `propose-new-time.ts` suggests an alternative.
- **Listener**: `calendar-invite-listener.ts` parses calendar invites.

This is a design example, and it isn't among the three examples that the proposal's checklist plans to implement.